**Q: I'm putting together a budget for Enterprise Frontier Safeguards, and I figured Anthropic provides the storage and puts it on our Anthropic invoice. Is that how it works?**

It isn't. With Anthropic's Enterprise Frontier Safeguards (EFS), the storage for inputs and outputs sits in your own account. You can use Amazon S3 or Google Cloud Storage, depending on where you use Claude. The bill for that storage comes from your cloud provider, charged as usual. For budgeting purposes, those charges include reads, writes and key operations, plus any network transfer that applies.